**Q: I'd like something I can print and read in two minutes. What's on the PDF that comes with the small-business plugin's month-end close?**

A: The month-end-prep skill from Anthropic pairs its workbook with a one-page PDF summary. From top to bottom it shows:

- The business name and the month
- Key Figures: Revenue, Gross Margin and Net Income, plus Payroll with its run count only when a payroll connector is connected
- A 150–250 word plain-English P&L narrative
- Action Items counts, or "Books are clean — no open items."
- The footer "Prepared [Date] · Powered by Claude"

Amounts carry the business's own currency code. The page uses a clean sans-serif font such as Helvetica, keeps margins of at least 0.75 in on all sides so it prints cleanly, and needs no logo.